**I'm new to the computer-use-best-practices demo in claude-quickstarts. It prints things to my terminal as it runs and also saves a record of each run. Which files are responsible for those two jobs?**

The saved record comes from `computer_use/trajectory.py`. That module handles the on-disk transcript, the images, and a scratch directory for each run. The project calls such a record a trajectory, stores recordings under `runs/…`, and includes a Streamlit viewer for them.

What appears in your terminal comes from `computer_use/render.py`, which handles turn headers, deltas, usage and banners. To change what gets written to disk, look at `trajectory.py`. To change how a turn looks on screen while the agent works, look at `render.py`.